**How to fetch a complete remote session transcript with the Compliance API**

1. Request the first page. Put the session's identifier in the path, and send the Compliance API key as a Bearer token in the `Authorization` header.

```bash
curl https://api.anthropic.com/v1/compliance/apps/sessions/remote/$CLAUDE_REMOTE_SESSION_ID/messages \
    -H 'anthropic-version: 2026-10-21' \
    -H "Authorization: Bearer $ANTHROPIC_COMPLIANCE_API_KEY"
```

2. Read the three top-level fields of the response. `data` is the array of transcript entries, `next_page` is the pagination token, and `session` is the session's metadata.

3. Sort the entries by `role`, which is `user`, `assistant` or `control`. The `control` role marks a control event: a permission request, an answer to one, or a request about a tool call on the user's own computer. A `control` entry can hold other blocks too, so check the `type` of each content block instead of assuming that all of them are control blocks.

4. Continue while `next_page` has a value. Pass it as the `page` parameter to get the following page.

```bash
curl -G https://api.anthropic.com/v1/compliance/apps/sessions/remote/$CLAUDE_REMOTE_SESSION_ID/messages \
    --data-urlencode "page=$NEXT_PAGE" \
    -H 'anthropic-version: 2026-10-21' \
    -H "Authorization: Bearer $ANTHROPIC_COMPLIANCE_API_KEY"
```

5. Stop when `next_page` is null, which means that no rows exist after the current page. The token is opaque. Its format may change without notice, so do not parse it or store it long-term.

Four fields inside `session` are always null on this messages endpoint: `started_by_user`, `user.email_address`, `claude_project_id` and `slack`. To get `user.email_address` or `started_by_user`, read them from the remote sessions list endpoint.